Whatever an agent reads is handed to a model run by somebody else, and Orla gives this as the reason Claude sees only a short tail of digits, such as 4417, in place of a card number, IBAN or wallet address. The shortening applies in structured fields and within free text alike. This is the default masking of requisites in the Orla connector for Claude. An owner may enable full detail for a single grant and is told exactly what that means on the same screen.